**Two storage fields, one request**

Setting both storage fields at once is how a bucket gets attached to a Claude Platform workspace whose Anthropic Human Review is still on. In an Enterprise Frontier Safeguards (EFS) setup, attaching a bucket or key while that review remains active is a change that Anthropic refuses. Combine the attachment and the switch-off of Human Review in a single call to the Admin API.